A university's course-scheduling project reaches the Claude API through a campus gateway that turns away requests lacking two labels, one for the team and one for the environment. The developer fell back to hand-written HTTP calls just to attach them.

The `ant` CLI adds custom HTTP headers to its API requests when the `ANTHROPIC_CUSTOM_HEADERS` environment variable is set. Each header is written as `Name: value`, one per line:

```bash
ANTHROPIC_CUSTOM_HEADERS="X-Team: scheduling
X-Environment: staging" ant --debug models list
```

Here `--debug` prints the request and response to stderr, which shows the headers that the command sends.

Two limits apply. The variable needs the latest version of `ant`. On Claude Models on Google Cloud (Anthropic managed), the CLI ignores it, so custom headers are not available there.